An IT administrator named Priya keeps a list of where each developer tool is downloaded from and who runs that channel. The web team has asked to use Claude Code inside WebStorm, and she needs to fill in both columns and write the install steps.

The Claude Code plugin for JetBrains IDEs is distributed through the JetBrains Marketplace, at `https://plugins.jetbrains.com/plugin/27310-claude-code-beta-`. Developers install it from there and then restart the IDE. For Priya's second column, the Marketplace is third-party software: Anthropic doesn't endorse, maintain or audit it. Anthropic's part is to submit the Claude Code plugin for publication on the Marketplace. Her steps should also cover the Claude Code CLI, because the plugin runs the `claude` command and doesn't include its own copy.